An operations director has bought software before that half the staff never opened. Ahead of proposing an AI tool for everyone, she wants evidence that a whole company can take one up and keep using it. Anthropic's case study on Chronograph, a portfolio monitoring and analytics platform for institutional private equity investors, gives two numbers on this point. It reports 100% employee adoption of Claude across all 150+ team members, and 80% daily active usage. The two figures measure different things. The first counts how many employees adopted Claude, and the second describes use from day to day. Chronograph's product was Claude Enterprise. In her proposal, the director should give both numbers and attribute them to Anthropic's case study of this one company.